**Concurrent edits and duplicate values on the Claude API**

Two callers may modify the same resource at once, or a request may supply a value that has to be unique and is already taken. In cases like these the request clashes with the resource's present state, and the Claude API reports status 409 with the type `conflict_error`. Send the request again after the conflict has been resolved.